The FDA clinical protocol template in the clinical-trial-protocol skill (anthropics/healthcare) says in Section 8.1, Efficacy Assessments, that the protocol should give a high-level discussion of all procedures, while detailed information can go in a separate document, a MOP or SOP. The timing of procedures at each study visit is captured in Section 1.3, Schedule of Activities (SoA), so those time points need not be included again. Section 8.1 should justify any sensitive procedures, such as provocative testing or deception, and note where approaches to decrease variability, such as centralized laboratory assessments, are used.